Priya administers Slack for a design agency that invites freelancers in as guests. She manages Claude Tag with the Anthropic Terraform provider, a public beta, and wants to know where one workspace's rule for Claude's behavior around guests was set.

The `anthropic_beta_claude_tag_slack_workspaces` data source reports this in `items.sources.guest_policy`, which names the settings level that the guest policy comes from. The guest policy is what Claude does in a channel while a Slack guest is in it, and the nearest level that sets it decides. The object has six read-only nested attributes: `default`, `slack_channel`, `slack_default`, `slack_grid_channel`, `slack_parent_channel` and `slack_workspace`.

Setting `include_inherited = true` takes the organization's Slack defaults into account, and every member of `sources` then names the level its value comes from.

```hcl
data "anthropic_beta_claude_tag_slack_workspaces" "agency" {
  slack_workspace_id = "T0123ABCD"
  include_inherited  = true
}

output "guest_policy_source" {
  value = data.anthropic_beta_claude_tag_slack_workspaces.agency.items[0].sources.guest_policy
}
```